**Q: We aren't enabling beta headers. Can we still nudge Claude Fable 5.1 to batch tool calls in our agent loop?**

Yes. With the `mid-conversation-system-clear-at-2026-08-21` beta, the nudge goes in a turn-scoped system message: a `role: "system"` entry with `clear_at: "next_user_message"`, which the API clears when a later user message exists. Without that beta, the nudge moves into the user message that returns your tool results.

Put the `tool_result` blocks first, then add a text block after them in that same message, containing this sentence:

```text
First privately list what you need next; then request every item that doesn't depend on another's result in this one response.
```

That placement keeps the instruction at the end of the current request.